**Q: Which callbacks does the headless virtual mic in the Zoom plugin's Video SDK for Linux guide implement, and what happens to the sender pointer at teardown?**

It implements four `IZoomVideoSDKVirtualAudioMic` callbacks. `onMicInitialize` stores the `IZoomVideoSDKAudioSender*`, the object used to send audio. `onMicStartSend` is where PCM audio is sent. `onMicStopSend` handles stopping and is left empty in this example. At teardown, `onMicUninitialized` resets the stored sender pointer to `nullptr`.

```cpp
class MyMic : public IZoomVideoSDKVirtualAudioMic {
    IZoomVideoSDKAudioSender* sender_;

    void onMicInitialize(IZoomVideoSDKAudioSender* sender) override {
        sender_ = sender;
    }

    void onMicStartSend() override {
        // Send PCM audio
    }

    void onMicStopSend() override {}
    void onMicUninitialized() override { sender_ = nullptr; }
};
```